Claude SDK tracing gives you OpenTelemetry observability into your own client, and its spans go directly from your environment to your exporter. That route differs from API tracing, where the Claude API delivers its spans to a destination, meaning an OTLP endpoint that you add for your organization. After SDK spans are delivered, the service that you chose holds the data outside Anthropic. How long it's kept and who can read it follow that service's retention and access controls.